**`found` and its `labels` list in Inference hooks**

`found` is the `sensitivity_labels.type` that comes with `labels`, a list of 0 to 16 Microsoft Purview sensitivity labels in no set order. An empty list says that Anthropic found no label in the upload:

```json
"sensitivity_labels": {
  "type": "found",
  "labels": []
}
```

The list reflects only what the file says about itself. A label is text inside the file, and anyone able to edit the file can change it or strip it out. File frames reach a Claude Enterprise organization's AI security server through file checks, which are in beta.